The prefixes `svac_` and `wrkspc_` tell two Claude API identifiers apart: an ID starting with `svac_` is a tagged service account ID, and one starting with `wrkspc_` is a tagged workspace ID. After a service account is removed from a workspace, the first kind appears in the response's `service_account_id` field and the second in its `workspace_id` field, each matching what the request named. That response is returned by Delete Service Account Workspace Member, one of the beta organization endpoints.